The container keeps quitting, yet the log file that an infrastructure contractor set up for his client's Claude Code session host says nothing about why.

He is running a runner for a Claude Code self-hosted environment, a public beta feature on Team and Enterprise plans. When a runner fails to start, the explanatory line can be found in its standard output and standard error, in the platform's container logs, or in the file set with `--log-file`. Most log lines start with a timestamp and `[self-hosted-runner]`.

The log file has one gap. For some causes, such as unparseable flags or an unreadable environment secret, the line begins with `error:` rather than containing `[runner:fatal]`, and the runner prints an `error:` line before it opens the log file. He should look for it in the terminal or the container logs.